The `name` in `SKILL.md` is what an administrator keeps unchanged when updating a skill that was added on its own in Claude for Government. Such a skill is held in a plugin that carries this name. Uploading the changed file through **Add plugins** on the **Plugins** card with the same `name` replaces the plugin that holds the skill. The upload also sets a new version automatically.